An interactive Claude Code session reads keystrokes from a terminal, and `claude` without the `-p` flag asks for an interactive session. Trouble arises if a pipe, a redirect, or a launching program's own input stream has taken the place of the terminal on stdin. macOS and Linux fall back to `/dev/tty`, but Windows has no fallback yet. When no keyboard source is available, v2.1.287 and later report `Claude Code can't read the keyboard here`.